# Troubleshooting: a Slack channel's own credential in Claude Tag

These entries are for Claude Tag admins (the **Owner** role or the **Claude Tag Admin** permission) who want one Slack workspace or channel to use its own credential for a service that Claude already holds a credential for. A "place" means a workspace or a channel.

**Expected behavior.** Start from the place's page and connect the service for that place. Under **Connect new**, the service shows **Connect a different** *service* **credential** beneath its name. If the place already had its own credential for the service, the new one replaces it. If the place inherited the service from its workspace or from the **Slack** level, Claude uses the new credential there instead of the inherited one.

**Symptom: the row can't be selected.** The credential can't be changed at that place. One cause is a channel rule that brings the service to the channel. Read the unavailable row, which states the reason.

**Symptom: a teammate used the setup link, but the channel hasn't switched.** A setup link lets the person who holds a secret submit it directly, and the credential becomes active only after you approve it. When you send the link from a place's connect form for a custom connector, or for a credential that replaces another, the place doesn't change over on its own. After the link is used, open the connector's page and pick the new credential for that place under **Assign access**.

**Symptom: it's unclear which level supplies the credential.** Agent Proxy, which injects credentials into Claude's requests at the network boundary, looks at the channel's credentials and domain entries first. The workspace's come next and the organization's last, and entries within each level are checked by priority. Inspect the levels in that same order.